**Q: My Managed Agents session has several threads. Is there a way to pull the history of just one of them?**

Yes. The Claude API has a beta endpoint for Managed Agents named List Session Thread Events, and it returns the events that belong to a single thread inside a session. You call it with a GET request:

```
GET /v1/sessions/{session_id}/threads/{thread_id}/events
```

Put the session's ID and the thread's ID into the path. The response holds a `data` array with that thread's events, such as `user.message` and `agent.message` entries, and a `next_page` cursor for fetching more. The reference examples for this beta endpoint send the header `anthropic-beta: managed-agents-2026-04-01`.